Before a month-end close packet goes to an accountant, or to any other recipient, the owner has to approve it under the rules of Anthropic's small-business plugin. Claude's instructions are to write a draft message, put it in front of the owner and wait. A save to the owner's own drive needs no such approval and happens automatically. This gate governs the publishing step of the close-month skill.